**Writable `~/.claude/settings.json`, yet the change doesn't last**

`~/.claude/settings.json` stores the choices that you save for new sessions from inside Claude Code. When you can write to this user settings file and a change still vanishes, two checks come next. First, find out whether the change was one that applies for a single session only. Second, look for a higher-precedence level that sets the same key: shared project settings, project local settings, the `--settings` flag and managed settings all rank above the user file. The `model` key has additional possible causes beyond these two.